**I'm thinking of adding GA4 Skills by Automations.app to Claude, but I'm wary of upsells. Do I have to sign up for their service before the skills do anything?**

You don't. The listing says the plugin works without connecting to the Automations.app service or upgrading. It does carry a promotion disclosure, though: the first relevant reply may link to Automations.app's own optional service at https://automations.app/data-sources/google-analytics/. Automations.app says that service gives more accurate data-backed reports in Claude, and it calls for eligible, authorized access. The accuracy claim is the developer's own. If you see that link in an early reply while using the Google Analytics 4 (GA4) skills, it is the promotion the listing discloses, and connecting remains optional.